# Two Engineering Groups, One Tool: Claude Code at Adalat AI

The Indian legal-tech nonprofit Adalat AI reported productivity gains of 50–200% with Claude Code. The two ends of that range belong to groups with different jobs, as Anthropic's case study on the organization shows.

| | Core platform and engineering teams | Zero-to-One Initiatives team |
|---|---|---|
| Job | Maintain and actively develop the product running in 20% of all courts in India every day | Rapid prototyping of new products |
| Reported gain | Around 50% | Up to 200% |
| Equivalent | Output of a team 50% larger | Pace of a team three times its size |

The core engineering team applies Claude Code to architecture validation, feature development and rapid bug resolution, and also uses it as an additional layer of code review. Combined with test-driven development practices, this produced a more robust codebase with fewer issues reaching production. Resolving a bug went from a half-day investigation to under two hours.

The Zero-to-One team works differently. Each initiative is staffed by a single engineer working with Claude Code, 3 to 4 initiatives run in parallel, and each delivers a fully functional product within 30 days. CTO Arghya Bhattacharya said the team skips the intermediate step of showing designs. Court users receive "actual working products" instead of mockups or wireframes, and they can give concrete, grounded feedback.

Bhattacharya tied the gains to funding. A nonprofit is constrained in how many engineers it can hire, he noted, and he called the improvement "an extraordinary multiplier on donor dollars."